Packing more items into each Claude API request is measured differently from most speed changes, and so is altering concurrency. For these two, the clock covers the entire job, run at the concurrency production uses. Every other change weighed on the eval is measured under a single value, chosen at the outset and left alone until the end. That value is the total concurrency of a measured latency search.